**Glossary: raw-JSON types and methods for responses in the Anthropic Java SDK**

The Anthropic Java SDK deserializes Claude API responses into Java classes. The entries below cover the tools for reaching the JSON underneath.

**`_additionalProperties()`** gives access to undocumented response properties. Its return type is `Map<String, JsonValue>`, and `get(...)` with the property name retrieves one entry.

**Underscore-prefixed accessor** is a method, such as `_id()`, that returns a property's raw JSON value wrapped in a `JsonField`.

**`com.anthropic.core.JsonField`** reports the state of a property. `isMissing()` covers absence from the JSON response, and `isNull()` covers a literal null. `asString()` returns an `Optional<String>` for checking whether the value was provided as a string; related methods include `asNumber()` and `asBoolean()`.

**`asUnknown()` and `convert(...)`** work as a pair when a value isn't the documented type, and try to deserialize it into an application-defined class.

**`com.anthropic.core.JsonValue`** is a JSON value, the kind stored in the additional-properties map.

**`JsonValue.Visitor`** is what `accept(...)` takes, in the form `accept(new JsonValue.Visitor<>() { ... })`. Overrides such as `visitNull()`, `visitBoolean(boolean value)` and `visitNumber(Number value)` each handle one JSON type, and `accept` returns the visitor method's result, for example a `String`. Types without an override go to `visitDefault`, which throws unless overridden.

The `JsonField` entries combine like this, given a built `client`, a `params` object and your own `MyClass`:

```java
JsonField<String> id = client.messages().create(params)._id();

if (!id.isMissing() && !id.isNull()) {
    Optional<String> text = id.asString();
    Optional<MyClass> custom = id.asUnknown().map(value -> value.convert(MyClass.class));
}
```